A research editor receives executive profiles of very uneven length. One is two sentences long, another runs three pages, and neither says where the person studied.

The company research workflow of Anthropic's initiating-coverage skill, found in the anthropics/financial-services repository on GitHub, fixes both length and content in Step 3 (Management Research). Each of the 3-4 key executives gets a bio of 300-400 words.

Six elements belong in every bio: current role and responsibilities; prior roles and companies, covering the last 2-3 positions; key accomplishments and track record; education and credentials; years of experience in the industry; and time at the current company. The editor can return both drafts with that checklist and the 300-400 word range, which also fills the gap on education.